# Troubleshooting: Claude Code's managed sandbox stopped granting access

**Symptom.** After an edit to the `sandbox` block of your managed settings (the policy your organization deploys to developers' machines), paths or domains that the policy allows are no longer granted, or the sandbox is tighter than you intended.

**Start with the version.** Claude Code v2.1.283 and later check each `sandbox` field individually and give a warning that names the faulty field and its outcome, so read that warning first. An older version reacts to an invalid value outside `credentials` by dropping all `sandbox` fields other than `credentials`, and the causes below that depend on per-field handling don't apply to it.

**Cause 1: a broken deny list (v2.1.283 or later).** An invalid deny list suspends the allow lists paired with it.

| Invalid value, or any entry in it | Withheld until fixed |
| :- | :- |
| `network.deniedDomains` | `network.allowedDomains` |
| `filesystem.denyRead` or `filesystem.denyWrite` | both `filesystem.allowRead` and `filesystem.allowWrite` |

Repair the deny list to lift the suspension.

**Cause 2: an unreadable Boolean (v2.1.283 or later).** Claude Code resolves it in the strict direction until you correct it. An invalid `allowUnsandboxedCommands`, which loosens the sandbox, counts as `false`, while an invalid `enabled` or `network.allowManagedDomainsOnly` counts as `true`. Two cases differ: a quoted `"true"` or `"false"` is accepted as that Boolean, and an invalid `failIfUnavailable` is dropped.

**Cause 3: a deliberate lock.** If a developer's own `filesystem.allowRead` path is ignored, look for `sandbox.filesystem.allowManagedReadPathsOnly`. With this managed-only key set to `true`, Claude Code respects `allowRead` paths from managed settings only. `denyRead` continues to merge from all sources, so a developer's deny entry still counts.